Tab characters in an agent's command get consumed if completion is on in the shell behind the worker's `bash` tool, and `!` can be read as a history reference. Your own sandbox image for a self-hosted Claude Managed Agents server avoids both through its Dockerfile, in lines that must come before any `USER` line:

```dockerfile
ENV histchars=
RUN printf '\nset disable-completion on\n' >> /etc/inputrc
ENV INPUTRC=/etc/inputrc TERMINFO=/etc/terminfo HISTFILE=/dev/null
RUN test -r /etc/terminfo/d/dumb
```

The same lines turn off the history file and locate the terminal description. `/etc/terminfo` is the directory for Alpine with `bash` installed. The variables being set are `histchars`, `INPUTRC`, `TERMINFO`, and `HISTFILE`.